**Q: Which endpoint lists the files my agent wrote? I run self-hosted Claude Managed Agents and assumed I could browse the sandbox's directory over the API.**

No API serves that directory. In self-hosted Claude Managed Agents, an agent keeps its files in the working directory of its sandbox, and on Kubernetes and Docker Compose that directory is `/workspace`.

Because you can't read the working directory through an endpoint, the way you move files depends on what runs your sandboxes. There are three setups, each with its own method: Kubernetes or Docker Compose, a worker that you start, and a container that you start for each session. Identify your setup first. With a worker that you start, for example, you read the files straight from the working directory afterward.